**Review notes on a latency benchmark for the Claude API**

The submitted benchmark compares the production Claude model with one candidate model, each at several effort levels (effort being the setting for how many tokens the model spends on thinking, text and tool calls). Four changes are needed before its numbers can support a decision.

1. **The candidate ran with production code unchanged.** Only the model name was swapped. Moving to another Claude model is a migration, and the candidate may have breaking changes. Apply them first, in a test runner or behind a flag, so that the timed version is the one that would ship. The full migration can wait until a model has been picked.

2. **Effort levels ran in blocks.** All tasks ran at one level on Monday morning and at the next level that afternoon. Seconds vary with traffic load, time of day and the network, so a block design mixes those influences into the comparison. Sweeping levels on the eval is the right method, but the levels should be interleaved in time.

3. **The headline metric is time to first token (TTFT).** The product shows replies to a waiting user, and TTFT can mislead here. If a model thinks before its first output, the user sees something later, even when that model's TTFT is the shorter one. Record the time to first visible output as well.

4. **No whole-task figure is reported.** Candidates should be ranked by seconds per completed task on the eval. Add a column for output tokens per task next to it, so that a reader can see how much each model wrote on the way to finishing.

Please rerun with these fixes and resubmit the table.